**Porting a Console procedure to a script**

Someone who has assigned an Enterprise Frontier Safeguards (EFS, in beta) Google Cloud Storage bucket by hand never had to disable Anthropic Human Review separately, since a Claude Console save does so within up to 2 hours. A script that only attaches the bucket through the Admin API misses that effect. If it gets `human_review_on_with_external_storage`, add the missing setting to the same request. If it gets `approval_required`, obtain Anthropic's approval to turn the review off. The setting to add is `inference_data_privacy.human_review`, with type `disabled`.